A data analyst named Omar borrowed a teammate's workstation for an afternoon and signed in to Claude Code with his Claude account. He wants that access gone, but he would like to stay signed in on his phone, his browser and Claude in Slack.

Logging out of all active sessions would do too much. It does log him out of Claude Code, but it also signs him out on every other device. To log out of Claude Code and stay signed in everywhere else, Omar should remove its authorization token instead. He first looks in Settings > Account, where Claude Code sign-ins made with a Claude account are listed with his other sessions and can be logged out. If they aren't listed there, he opens Settings > Claude Code and clicks the trash can icon to remove the token.